**Holding an idle session on a Claude Code self-hosted runner**

*Our runners release idle sessions, which is usually great, but sometimes a session still has processes running and I'd like it to stay put. Can the host signal that?*

It can, through `--hold-idle-file <path>` (environment variable `SELF_HOSTED_RUNNER_HOLD_IDLE_FILE`). The flag names a file that your host keeps changing in order to hold an idle session on the runner, delaying the release that `--release-idle-session-min` would trigger. It is unset by default and requires Claude Code v2.1.311 or later.

The hold has a ceiling: `--max-hold-min`, default `1440`, releases a held session anyway that many minutes after it went idle. The runner is the process that executes Claude Code cloud sessions on your hosts in a self-hosted environment, in public beta on Team and Enterprise plans.